**A session that lost its agent's effort level**

Suppose a Claude Managed Agents agent is saved with `effort` set to `max`, and one session started from it runs at the model's default effort instead. This happens when the session was created with a `model` value of its own that lacks `effort`:

```json
{"id": "claude-opus-5-6"}
```

Nothing is merged from the agent, because a per-session `model` override swaps out the whole object. Restating `effort` alongside `id` in the override sets the level the session uses.